**Q: One of my responses got cut off at a limit. Does the Anthropic PHP SDK have a way to pick it back up instead of starting over?**

Yes, in beta. Version 1.25.0 of the Anthropic PHP SDK, released on 2026-12-22, added support for resumption, which continues a response that stopped at a limit. It takes two steps: send the `resumption-2026-10-08` beta, and enable `resumption`.

The same release added support for server timeouts through `server_timeout_minutes`, which sets how long the server works on a request.

Check one thing when you upgrade: 1.25.0 also turned `stop_details` in the beta types into a union, so check its type before you read a refusal's fields.